**Q: No `checkout` hook on our runner, the branch exists, and the session still says it's missing. We do use `--git-host-rewrite`. Related?**

It can be. On a Claude Code self-hosted runner with no `checkout` lifecycle hook, the runner fetches the branch itself. When a `--git-host-rewrite` applies to the repository, the host to check is the one it rewrites to. Confirm that this host has the branch under the same name, and push the branch there if it doesn't. Once that's done, send the session a new message, or start a new session from a branch that has been pushed. Self-hosted environments run Claude Code cloud sessions on runners inside your network and are in public beta on Team and Enterprise plans.